Dozens of approval prompts interrupt Ingrid's test-and-fix loop, because her settings ask before any shell command. She wants routine commands to flow while pushes to the remote still stop for her.

With sandboxing enabled in Claude Code, she sets `sandbox.autoAllowBashIfSandboxed` to `true`:

```json
{
  "sandbox": { "autoAllowBashIfSandboxed": true }
}
```

Sandboxed Bash commands then run unprompted, even with a bare `Bash` or `Bash(*)` ask rule in place, since the sandbox stands in for that whole-tool prompt. Plan mode skips the substitution, and in auto mode on v2.1.345 or later the setting doesn't approve commands.

Some prompts remain. A content-scoped ask rule such as `Bash(git push *)` still forces one, which gives Ingrid her checkpoint. Other sandboxed commands can go through the regular permission flow too. Commands that won't run sandboxed, such as excluded commands, obey the bare `Bash` ask rule as usual.